**Q: Why do reviewers of the Anthropic Terraform provider care so much about schema versions and state upgraders?**

The provider's REVIEW.md explains that Terraform keeps every value the old provider returned in the state file. On the next plan, it hands those values to the new provider, decoded against the new schema. The file names three ways this goes wrong:

- An attribute retyped or reshaped without a schema `Version` bump and a `StateUpgrader` can fail that decode for every existing resource, or decode into something else.
- A `Version` raised without an upgrader from every earlier version fails the decode outright.
- An upgrader that drops or reinterprets a value corrupts state quietly.

All three belong to the breaking-change class "existing state no longer reads, or reads as something else".